**Keeping automatic summaries alive in a Ruby tool runner**

Automatic summarizing at a token count still works in Ruby on Claude API version `2026-10-21`, but the API performs it (server-side compaction, a beta). Choose a threshold of 50,000 tokens or more, such as the 80,000 shown here, and pass it to `client.beta.messages.tool_runner`. These arguments supersede the removed keyword `compaction_control:`, which v1.74.0 of the SDK had already answered with an `ArgumentError`.

```ruby
runner = client.beta.messages.tool_runner(
  # ...
  betas: ["compact-2026-01-12"],
  context_management: {
    edits: [{type: :compact_20260112, trigger: {type: :input_tokens, value: 80_000}}]
  }
)
```